**Q: I thought every Claude Enterprise organization could enable Chat and Cowork unified. Are there configurations that rule it out?**

There are three. The new unified Claude experience, which admins see as Chat and Cowork unified, isn't available to organizations with zero data retention (ZDR), the HIPAA-ready configuration, or customer-managed encryption keys (CMEK). Admins in those organizations can't turn on Chat and Cowork unified, and members keep using chat and Cowork as they do today. HIPAA support is expected after general availability, and CMEK support is planned for a later release. An organization that turns on CMEK after it has already turned on the new experience loses access to the experience.